**One eval case on a stopwatch: what a Claude API runner should record**

The timings below are illustrative. They follow one model call inside an agent's episode (a full run of one task) and show which seconds belong to the model.

| Phase | Seconds | In the model-latency column? |
|---|---|---|
| Waiting locally behind a semaphore | 2.0 | No |
| First attempt, which ends in a transient error | 0.5 | No |
| Backoff sleep | 1.5 | No |
| Final successful request | 3.0 | Yes |
| Post-processing of the output | 0.4 | No |

The stopwatch reads 7.4 seconds, yet model latency is 3.0. Only the final successful request is timed for that column. The 7.4 figure can be stored in its own total wall-clock field when it is useful.

When the successful response arrives, the runner copies four token counts from its `usage` block: input, output, cache-read and cache-write. Guessing from string length is no substitute, because the error can be large enough to flip a cost comparison between two variants.

The agent next calls a search tool that takes six seconds. That call gets its own record, as does every later model call and tool call, with tokens, cost and timing. Had the runner kept only an episode total, those six seconds could be blamed on the model as easily as on the tool.

All three habits belong to metrics hygiene, the check that a performance number reflects the model under test and not the rig. The check matters because an eval is usually asked what quality is available at what cost and latency, a question that pass rate alone rarely settles.